"Trust but verify," the Claude Code team's code review norm of letting Claude handle style, bugs and tests while humans review where expertise matters, is not a fixed division. Fiona Fung, Director of Engineering for Claude Code and Claude Cowork, advised at Code w/ Claude SF 2026 that teams continually evaluate it. Her reason was that the right balance of trust versus verify will keep changing as the models improve.